A game studio's level editor has Claude save maps through a tool whose arguments stream in live. Now and then the Python process crashes with `ValueError` inside `for event in stream`, even though the developer put a `try` around `stream.get_final_message()`.

The guard is in the wrong place. With eager input streaming (`"eager_input_streaming": True` on a Claude API tool), JSON that the Anthropic Python SDK cannot parse at all raises `ValueError` from the stream iterator. The `try` has to enclose the stream:

```python
json_retries = 0
while True:
    try:
        with client.messages.stream(
            model="claude-opus-5-6",
            max_tokens=64000,
            tools=tools,
            messages=messages,
        ) as stream:
            for event in stream:
                pass  # display events here
            response = stream.get_final_message()
        json_retries = 0
    except ValueError:
        json_retries += 1
        if json_retries > 2:
            raise
        continue
    break  # a full loop handles response here
```

The editor cannot answer with an error `tool_result`. The exception fires before the `tool_use` block completes, so no `tool_use_id` exists to reply to. The recovery is to send the same turn again, a bounded number of times.